**Resolution tier and the oversized-image check**

A Claude model's resolution tier, standard or high-resolution, sets the image limits that `"oversized_image": "error"` enforces. That setting goes in an image block's `transformations` field and rejects any image that would be resized. A 1920×1080 image is within the high-resolution tier's limits and passes. A standard-tier model would reduce it to 1456×819, so there the request is rejected. When a Messages request names more than one model, the limits of every named model count toward the check.